**Q: So I went through the whole Plaid sign-in, picked my accounts, came back to Claude, and the bank isn't in my Personal Finance linked accounts. Now what?**

Give it a minute or two, then open Personal Finance again. If the bank still isn't listed, Claude didn't save it and you need to link it again. On the second try, finish within 10 minutes, don't close Plaid yourself, and return to Claude right away. Plaid is the network through which you sign in to your bank so Claude can read the accounts you share. Personal Finance is in beta on Pro, Max, and Ultra plans in the US only.